**Some sessions are mid-run. How do I roll my fix out to them?**

*Experienced with the platform, but this is my first risk detection cleanup on self-hosted Claude Managed Agents. The agent itself is already corrected.*

Interrupt the running sessions first. Then go through each of the agent's sessions and pick one of two options: update its tools, or archive it. This pass is needed because existing sessions keep the tool set that they began with, whatever you changed on the agent.

The choice is made per session, so you can update some and archive others. Be careful with archiving: you can't undo it, and an archived session can lose its files.